A security engineer is working out why a sandbox blocked a request, and he would also like structured events for his monitoring system. An NVIDIA OpenShell sandbox has two read-only local logs for debugging policy behavior, according to the OpenShell v0.1.2 policy advisor guide in anthropics/claude-quickstarts.

`/var/log/openshell.YYYY-MM-DD.log` is the shorthand log of sandbox activity. It is what the local policy API's `/v1/denials` endpoint, which lists recent network and L7 denials, reads from.

`/var/log/openshell-ocsf.YYYY-MM-DD.log` holds full OCSF JSON events and is useful for SIEM ingestion. It is written only when the `ocsf_json_enabled` setting is on, so he needs that setting enabled to get it. `/v1/denials` does not use this second file.